Tobias is the only developer at an online bicycle shop, and the owner wants customers to chat with an assistant about frames and parts. He has started a list of everything he would have to build himself: somewhere to run the agent, a way to keep each conversation, and a chat screen.

Before writing any of it with the Claude Agent SDK, he should look at Claude Managed Agents. That is the advice of the Claude Cookbook guide "Hosting your agent" (May 22, 2026) for a customer-facing chat product. Managed Agents provides hosting, sessions and a UI out of the box, which covers his three items and lets him skip most of the guide's container work. The Agent SDK remains the right choice when the need is programmatic control, such as batch jobs, internal tools or an agent embedded in his own backend.